**A first test from the terminal**

Before her team writes any code, a platform engineer named Noor wants to see with her own eyes what the organization's asks for higher Claude spending caps look like. She has a terminal and an API key stored in an environment variable.

One curl command against the Claude API's List Spend Limit Increase Requests endpoint, in the beta organization part of the API reference, is enough. The documented example call is:

```bash
curl https://api.anthropic.com/v1/organizations/spend_limit_increase_requests \
    -H 'anthropic-version: 2026-10-21' \
    -H "Authorization: Bearer $ANTHROPIC_API_KEY"
```

Two headers appear here. `anthropic-version` is an optional string header that this endpoint accepts, and the example sets it to `2026-10-21`. The `Authorization` header sends the key from `$ANTHROPIC_API_KEY` as a bearer token. With no query parameters, the call uses the default `limit` of 20 and returns all statuses.